**`client.beta.messages.create` in the Claude Python SDK**

`client.beta.messages.create` sends a message request through the Python SDK's beta namespace, and its `betas` argument lists the experimental features to enable. This call to `claude-opus-5-6` enables the context editing beta:

```python
client = Anthropic()

response = client.beta.messages.create(
    model="claude-opus-5-6",
    max_tokens=1024,
    messages=[{"role": "user", "content": "Hello, Claude"}],
    betas=["context-management-2025-06-27"],
)

print(response.content)
```

The string `context-management-2025-06-27` is the beta name for context editing. The SDK places it in the `anthropic-beta` header of the outgoing Claude API request.